The session state machine, meaning the ordered stages that a Zoom Video SDK session passes through, should be consistent on every platform according to the Zoom plugin's guide "Native Video SDK Multi-Platform Delivery". The guide writes the sequence as:

```
init -> join -> media -> leave
```

The platforms in scope are Android, iOS, macOS, and Unity. This recommendation is the second of four steps in the guide's delivery model, coming after standardization of the backend token service contract. The Zoom plugin is a partner-built plugin for Claude.